**Which beta header value goes with event deltas in Claude Managed Agents, and is it Claude API only?**

The beta header is `managed-agents-2026-04-01`. Event deltas are the feature that lets a client render an agent's response as a live preview while the model is still generating it, and they are not limited to the Claude API. The feature has beta status on four platforms:

- Claude API
- Amazon Bedrock
- Claude Platform on AWS
- Claude Models on Google Cloud (Anthropic managed)

Previews also need an opt-in on each stream connection. Add the `event_deltas[]` query parameter with `agent.message`, `agent.thinking`, or both. Without that parameter, response text arrives as buffered `agent.message` events, each sent after its model request completes.